Actively AI built a cross-account agentic search system for sales teams on Claude Managed Agents, answering questions such as which accounts to reach out to today. Because customers want answers refreshed regularly, it replaced the scheduling infrastructure it had built itself with scheduled deployments. The company says this greatly simplified its stack and improved its product cycles.